**Tools, APIs and MCP servers in the Celigo plugin**

Three skills in the Celigo plugin, which is listed in the Claude marketplace, build resources that refer to one another: building-tools, building-apis and building-mcp-servers.

A Celigo tool resource is a reusable building block. It encapsulates lookups, imports, transforms, and branching behind input/output contracts. The building-tools skill is the one for building these resources. Flows, APIs, AI agents, and MCP servers are among the things that can call a Celigo tool, so a single tool can be used from more than one kind of caller.

A Celigo API, the subject of building-apis, is a custom HTTP endpoint. External systems use it to push data or to query data synchronously through Celigo integrations. The skill applies when someone is creating an API or proxying authenticated requests, among other uses.

A Celigo MCP server resource is also an endpoint, but its audience is external AI agents and MCP clients. What it exposes to them is Tools and builder-mode APIs. The building-mcp-servers skill is used for tasks that include creating MCP servers and linking tools or APIs.

Taken together, the definitions describe two links. An API is one of the callers of a tool, and an MCP server can expose both Tools and builder-mode APIs to agents and clients outside Celigo.